The living-suite approach to eval maintenance changes the case set of a Claude API eval in two ways. It adds cases: each new failure mode observed in production is written up as an eval case. It also revises cases: items that have become saturated, meaning they no longer help distinguish the systems being compared, are hardened. The same approach covers the grader, since the judge is re-calibrated when it drifts. It is a practice to suggest whether or not an audit found problems.